Moving a project off v1 of the Model Context Protocol (MCP) TypeScript SDK (`@modelcontextprotocol/sdk`, which receives only bug and security fixes) and onto v2 (`@modelcontextprotocol/server`, the current stable release) is done with a codemod. The migration command, as listed in the mcp-builder skill of Anthropic's anthropics/skills repository, ends with a dot and reads:

```
npx @modelcontextprotocol/codemod@latest v1-to-v2 .
```